An IT manager at a mid-sized services company has no machine learning engineers on staff. Reading about Humach's AI-assisted contact operations, he wants to know whether Humach built everything alone or brought in outside help, and who ran the technical work.

Humach, a customer experience solutions provider, brought in a partner. The Claude customer case study on Humach says the company partnered with Innovative Solutions, an Amazon Web Services (AWS) Premier Tier Services partner specializing in AWS AI and machine learning services. Travis Rehl, CTO at Innovative Solutions, led the implementation of large language model (LLM) technology from Amazon Bedrock. Bedrock provided access to various LLMs, Claude among them. Humach and Innovative Solutions then chose Claude in Amazon Bedrock, partly because its availability there simplified deployment and management and fit Humach's existing AWS infrastructure.